**Q: I've been regex-matching the text that Claude Code prints when I enable, disable, or update plugins. Is there machine-readable output?**

`claude plugin enable`, `claude plugin disable`, and `claude plugin update` all accept `--json`:

```bash
claude plugin disable formatter --json
```

The result is one JSON object on the last line of stdout, in the same format as `claude plugin install --json`, so parse only that line. Three fields are always present: `command` (the subcommand that ran), `outcome` (`ok` or `failed`), and `message` (a human-readable description). Others, such as `failureCode`, appear only when they apply. A usage error, such as an invalid `--scope`, prints no result line and exits `1` with the reason on stderr.